`list_tabs`, `new_tab`, `switch_tab`, and `close_tab` share one result format in the browser use tool (`browser_toolset_20260801`) on the Claude API. On success, the result's `content` is exactly one `browser_state` block (the structured report of open tabs) with no text and no image, and the API writes the text that Claude receives. On failure the shape reverses: `content` holds ordinary error text, the result has `is_error: true`, and no `browser_state` block is included.